An operator who connects self-hosted Claude Managed Agents to an SMTP server splits the configuration between two places. On both Docker Compose and Kubernetes, everything apart from the password belongs in the server's settings file:

```yaml
mail:
  host: smtp.example.com
  from: cma-server@example.com
  recipients:
    - alerts@example.com
  username: mailer
console:
  url: https://cma.example.com
```

This YAML has no password line, because the server takes the SMTP password only from its environment. That environment-only setting is `mail.password`, and the variable that sets it is `CMA_MAIL__PASSWORD`.